**Why Claude or Claude Code asks you to wait**

Someone who has sent many messages to Claude, or spent a long stretch working in Claude Code, may reach a point where they have to wait before continuing. That pause comes from Claude's usage limit. You can picture it as a budget for conversation: chat messages and work in Claude Code draw it down over a specific period, and once it is spent you wait until the limit resets.